Classifier refusals are responses that end because a safety classifier, a check on requests and responses, declined the request. For the models that support them, they are always on in the Messages API and always on in Managed Agents. Their status on the Claude API differs between the two: available for the Messages API, and beta for Managed Agents.